A tool for auto-repair shops tidies up service manuals. Its prompt shows how the opening section on brakes should look, with numbered steps and bold torque values. Claude Opus 4.8 reformats that section correctly and leaves the ones on suspension and steering untouched.

The cause is literal instruction following. Claude Opus 4.8 reads prompts literally and explicitly, and it does not silently carry an instruction from one item over to another. The tendency is strongest at lower levels of the effort parameter, the setting that trades capability for speed and cost. To have the rule cover the whole manual, the developer spells out the scope in the prompt:

```text
Apply this formatting to every section, not just the first one.
```

Any other rule that should reach all sections needs its scope stated just as plainly.